**I start every chat with Claude by pasting in the same notes on how I like things done and how our process works. A colleague told me skills are supposed to end that repetition. Is she right?**

She is, according to Anthropic's "The Complete Guide to Building Skills for Claude." A skill is a folder of instructions that teaches Claude how to handle specific tasks or workflows, and the guide presents skills as the alternative to re-explaining yourself in every conversation. It names three things people otherwise repeat: preferences, processes and domain expertise. Your notes cover the first two. In the guide's words, skills let you "teach Claude once and benefit every time."